A solo developer has built a code-review service on the Claude API, and a client has agreed to pay Anthropic for its own usage. He wants to know what he has to set up on his side.

Linked billing, in beta as of November 17, 2026, lets a product bill a customer's usage to that customer's Claude Platform organization. Builders start with two steps. First, he creates an OAuth app in the Claude Console. Second, he adds `billing_policy` to the requests that the customer pays for, since the product chooses who pays on each request.

The beta covers requests to `/v1/messages` and `/v1/chat/completions`, and both organizations must pay Anthropic directly. On the client's side, someone with the Admin or Billing role approves the link on an Anthropic-hosted page.